`Params` is a public field on the tool runner in the Go SDK for the Claude API. The tool runner is a beta helper that automates the cycle of tool calls and tool results, and this field holds its request parameters. An assignment to `runner.Params` made between two calls to `NextMessage(ctx)` takes effect on the next API request. This loop raises the output token limit after a response:

```go
for {
	message, err := runner.NextMessage(ctx)
	if err != nil {
		log.Fatal(err)
	}
	if message == nil {
		break
	}
	runner.Params.MaxTokens = 2048
}
```